Someone drafting a plan for a new medical device company expects early losses and is tempted to start the model with a stock of past losses to offset later taxes. The NOL (net operating loss) carryforward schedule in the 3-statement-model skill's formula reference, part of the model-builder plugin in Anthropic's anthropics/financial-services repository, rules that out:

```
Beginning NOL Balance (Year 1 / Formation = 0)
+ NOL Generated (if EBT < 0, then ABS(EBT), else 0)
- NOL Utilized (limited by taxable income and utilization cap)
= Ending NOL Balance
```

For a new business or the first modeled period, the beginning balance is 0. The balance can increase only through realized losses, meaning periods when pre-tax income (EBT) is below zero, and the amount generated is the absolute value of EBT. In the file's words, "NOL cannot be created from thin air or assumed". A first-year EBT of −150 produces an ending NOL balance of 150.